A translation bureau is adding a PHP glossary checker beside its existing tools, all of which use a Claude model older than Claude 4.7 on Amazon Bedrock. For consistent results the checker should use that same model, and the developer is about to install the newest release of the Anthropic PHP SDK.

The newest release is the wrong pick here. Versions 1.0.0 and later of `anthropic-ai/sdk` send API version `2026-10-21` with their requests, and Bedrock accepts that API version only for Claude 4.7 and later. To use an older model on Bedrock, the package is pinned to the 0.x line:

```bash
composer require "anthropic-ai/sdk:^0.61"
```

The pin is needed for the combination of Bedrock and a model older than Claude 4.7. If the bureau later adopts Claude 4.7 or a newer model on Bedrock, SDK 1.0.0 and later send an API version that Bedrock accepts.